**Textbook passage: native and web coordination in a Zoom Virtual Agent iOS integration**

The Zoom plugin, a partner-built Claude plugin in Anthropic's knowledge-work-plugins repository, helps plan, build and debug Zoom integrations. Its virtual-agent skill includes an iOS troubleshooting guide, "iOS Common Issues", and three of the guide's entries concern how an app's native code and the web page it hosts work together.

The first entry covers message handlers, the named receivers that injected JavaScript refers to. When they are not triggering, the guide gives two checks. One is about timing: the `WKUserScript` that carries the injected JavaScript, along with the handlers, has to be registered before the page loads. The other is about naming: each handler's name must exactly match the reference to it in the injected JavaScript.

The second entry covers a URL that opens unexpectedly. The remedy is to branch explicitly in `decidePolicyForNavigationAction`, the method where the app decides how to treat a navigation. The guide adds that the `_blank` and `window.open` paths are to be handled as separate cases.

The third entry, headed "Deprecated `openURL` Command Drift", concerns which mechanism should open links at all. The guide labels the `openURL` command deprecated and says that command-based URL opening belongs in a fallback role. What it prefers is DOM links, meaning links in the page itself, and `window.open`, with routing driven by the delegate.

The second and third entries connect. The preferred approach relies on `window.open` and delegate-driven routing, and `window.open` is also one of the paths that the guide says needs separate handling when URLs open unexpectedly.